**Q: Odd one: we set a 90-day approval lifetime for scheduled tasks in Claude Desktop on 3P, yet tasks ask for MCP tool approval again right after the app restarts. The value comes from our bootstrap server. Bug?**

That is the defined behavior. When a bootstrap server, which returns managed configuration to the app, is what sets `mcpScheduledTaskApprovalLifetimeDays`, scheduled tasks ask again after each app start until the app has fetched the configuration. The extra prompts are confined to the window between launch and that fetch.

The key is an integer from 0 to 3,650, available since version 2.7032.0, and counts the days a scheduled task reuses a persistent MCP tool approval before asking again.